Phase 3 of the Optimization Function Selection skill in Anthropic's bio-research plugin selects and articulates an evaluation framework from the project's primary goal. Goal A (fundamental knowledge) maps to Basic Science, B (enable experiments) to Technology Development, and C (solve a practical problem) to Invention. The scientist then states the framework, defines what the X-axis and Y-axis measure, and scores each Low, Medium or High with reasoning. A threshold check follows: the project should score at least medium-high on one axis, and low-medium on both means there is a problem.